**Swapping a server tool for a custom tool of the same name**

A team decides mid-conversation to replace an Anthropic-defined server tool with its own custom implementation and defines the custom tool by value under the server tool's name. The Claude Messages API, with the `inline-tools-2026-09-15` beta header, refuses the request because the name now points to a different type of tool. Moving that server tool to a newer version of itself under the same name would have been accepted. The refusal is a 400 error whose `error.details.error_code` is `tool_name_conflict`.